**Q: Just checking before we try it: an engineer still owns the design choice when we use the trade-study-report skill, and it won't update our systems?**

That's right on both counts. The trade-study-report skill in the Claude for Manufacturing plugin states that it "recommends; it does not decide." Its decision memo is a draft that an engineer reviews, signs and defends in the design review, and nothing in it commits the plant to a design choice. Nothing is written back to any system of record. The skill compares its role to two others in the plugin: `customer-inquiry-intake` recommends a bid, and `root-cause-capa` ranks candidate causes without concluding.